In anthropics/claude-cookbooks, the `review-pr` command tells Claude to open with three `gh pr` commands. `$ARGUMENTS` stands for the number or URL of the pull request under review. Step 1 checks out the pull request:

```
gh pr checkout $ARGUMENTS
```

Step 2 gathers context by getting the pull request's details and its diff:

```
gh pr view $ARGUMENTS
gh pr diff $ARGUMENTS
```

Both steps come before the code review itself.